**Spotting when a Managed Agents session gets condensed**

*We run long sessions on Claude Managed Agents and I'd like to log each time the history is shortened. Does that even happen without configuration, and how would I see it?*

It does, and there is an event for it. In Managed Agents, compaction (beta) is always on: the session's conversation history is compacted so that it fits the context window, with nothing for you to enable. Every compaction emits an `agent.thread_context_compacted` event, so watching for that event tells you when one occurred.

The Messages API behaves differently. There, threshold compaction stays off until you add a `compact_20260112` edit to `context_management.edits` and send the `compact-2026-01-12` beta header.